**I'm new to automated review tools and I'm worried about wading through pages of vague comments. What does Anthropic say a finding from Code Review actually looks like?**

By Anthropic's description, each finding in the generally available version of Code Review is clear and concise, covering three things in a few sentences: what the problem is, what triggers it, and how to fix it. Anthropic also says that this version catches more of the bugs that matter. Both points are Anthropic's own claims, made when Code Review left research preview for Claude Team and Enterprise organizations, where it listed them under the heading of better findings.